`install_apps.py`, a script of the m5-onboard skill in the cwc-makers plugin, locates the repo's `buddy/device/` directory (the MicroPython app bundle for M5Stack devices) relative to its own file. It starts from this expression and walks up the directory tree:

```python
os.path.realpath(__file__)
```

As a result the lookup works for any clone location, and it also covers symlinked skill installs at `~/.claude/skills/m5-onboard/`.